**Filling in the dependency sheet for a board-game helper**

A developer keeps a one-page record for every service her board-game rules app relies on. She now runs the agent's jobs on her own server and has three blanks left: release stage, where it's offered, and what happens to old conversations.

For self-hosted workers in Claude Managed Agents, the release stage is beta, identified by the header `managed-agents-2026-04-01`. The feature is offered on the Claude API and on Claude Platform on AWS, in beta on both.

As for old conversations, sessions are stateful resources, and their transcripts persist until you delete them. If she wants finished test sessions' transcripts gone, deleting them is her job. Managed Agents is not eligible for zero data retention (ZDR), with one exception: self-hosted Managed Agents under Legacy ZDR. Self-hosting by itself doesn't meet that exception, which also requires Legacy ZDR.